**Reaching Paycor's workforce intelligence from Claude**

Completing Paycor workflow tasks, finding workforce insights and getting answers to HR and payroll questions are the jobs that Paycor's AI-powered assistant is described as helping with. For people who want that help inside Claude, the Claude marketplace carries a plugin that links Claude to Paycor's workforce intelligence experience. Both the assistant and the marketplace listing go by the name Paycor WISE Assistant.